**A teammate wants an admin key with `write:claude_tag` so she can rotate one secret. What else would that key let her change?**

More than that one secret. Any Enterprise Admin API key with the `write:claude_tag` scope can update or delete Claude Tag Bundle credentials that people added outside the Claude Tag API, such as in claude.ai. The exception is read-only credentials, whose `read_only` is `true`: the API can't update or delete those.

Deleting a credential can't be undone, and adding it again takes your own copy of the secret, so limit who holds a key with that scope. Someone who only needs to audit which credentials a Bundle holds needs `read:claude_tag` instead. The Claude Tag API is in beta and is available to Claude Enterprise organizations only.